A Managed Agents run that is left open goes on spending money until it hits its budget. For that reason, anyone who sees a message that a session was not archived while building a wiki should archive the session manually. The message comes from the notebook of Anthropic's knowledge-wiki quickstart (`managed-agents/knowledge-wiki` in anthropics/claude-quickstarts), specifically from its long build cell, "Run the build", whose cleanup code tries to archive the session itself when the kernel is interrupted.